**`/usr/local/sbin/save-agent-proxy-secret`**

`save-agent-proxy-secret` is a script you save on the Linux VM of Claude Code's self-hosted Agent Proxy, owned by root at mode 755, to store a bearer token. Kubernetes setups skip it. It requires a terminal, reads the token silently, writes a temp file under `umask 077`, gives it to `agent-proxy:agent-proxy`, and moves it into place.

```bash
#!/bin/bash
set -eu
umask 077
DIR=/etc/agent-proxy/secrets
[ -t 0 ] || { echo 'Run this in a terminal' >&2; exit 1; }
install -d -m 755 "$DIR"
read -rs -p 'Token: ' TOKEN
echo
[ -n "$TOKEN" ] || { echo 'No token entered' >&2; exit 1; }
TMP=$(mktemp -p "$DIR")
trap 'rm -f "$TMP"' EXIT
printf 'Bearer %s' "$TOKEN" > "$TMP"
chown agent-proxy:agent-proxy "$TMP"
mv "$TMP" "$DIR/example-api-token"
echo Saved
```

Because the file is replaced in one step, the proxy reads only a whole value.